Sending a floor plan's actual bytes to the Claude API from C# means supplying two things: the bytes encoded as base64 text, and a label for the format. `Convert.ToBase64String(File.ReadAllBytes(...))` produces the text, and `MediaType.ImagePng` labels a PNG. The C# SDK type that holds both is `Base64ImageSource`, through its `Data` and `MediaType` properties.

```csharp
new ImageBlockParam
{
    Source = new Base64ImageSource
    {
        Data = Convert.ToBase64String(File.ReadAllBytes("floorplan.png")),
        MediaType = MediaType.ImagePng,
    },
},
```